Sessions sometimes call a host, such as an internal server, whose certificate was signed by a private certificate authority (CA). Claude Code's self-hosted Agent Proxy verifies such hosts with the certificates that its own machine trusts, so the private CA's certificate has to be added there. The place for it is the machine's trust store or, for a pod, the image's trust store. A restart of the proxy completes the change.